An IT administrator gets a request from a teammate to start using a plugin that works with the company's Vanta program. The teammate argues that anything shown on claude.com must have had its tools verified by Anthropic.

The Claude marketplace listing for the Vanta connector plugin says otherwise. Its warning reads: "Only use plugins from developers you trust. Anthropic does not control which tools developers make available and cannot verify that they will work as intended or that they won’t change."

That statement has three parts. Anthropic does not control which tools are offered, it cannot verify that they will work as intended, and it cannot verify that they will stay the same. The administrator's decision therefore rests on whether he trusts the plugin's developer, with the understanding that listed tools such as `createPolicies` or `createControls` could change.